Summaries returned by subagents give a longer-running agent less to work with than the full results of earlier steps held in its own main context window, Anthropic argues. With those results in view, the agent can link them together and produce richer outputs and better insights, while the system needs fewer context windows and fewer lossy handoffs. In "Building agents: When to fold subagents into your main agent loop," Anthropic states this argument as "shared context produces better answers."